**Decision guide: structured outputs or citations for limiting Claude's output**

A product built on Claude counts as non-promptable only when the product enforces limits on what end customers can send, what they can see, or both. To limit what customers see, the Claude API gives you two features to build on. The choice depends on the form that your reply takes.

**Can the reply be assembled from your own records?** Choose structured outputs, which make Claude's response follow a schema you define. Have Claude return values that your code looks up, such as product IDs, and display the data you retrieve. Two checks apply:

- Review the schema for open text fields. A field that accepts any text is not a limit, even though it sits inside a schema.
- If you use a customer-managed key, find out what the key turns off or changes. Structured outputs with some models are among the features affected, so confirm this for your model before you depend on the feature.

**Does the product have to answer in sentences?** Choose citations, which tie Claude's statements to the content you supplied. Have Claude answer only from content you control, and use the citations to check each reply against that content before you display it.

**Do you want both?** One request cannot use citations together with structured outputs. Decide which guardrail a given request relies on.

| Reply form | Feature | What your code does |
|---|---|---|
| Records from your data | Structured outputs | Looks up the returned values |
| Sentences | Citations | Checks the reply against your content before display |